**Did tone of voice matter at all when Grab chose Claude for its Merchant AI Assistant? I'd guess it did, since shop owners are on the other end.**

It did. Anthropic's case study on Grab singles out tone as especially important in the decision to use Claude for the Merchant AI Assistant, Grab's AI advisor for its merchant partners. What counted was Claude's ability to keep an authentic and empathetic human tone when engaging with Grab's wide range of users. This sat alongside Grab's evaluations of multiple AI models, in which Grab Product Manager Chris Collard said Claude models performed best for Grab's requirements.